**Fix the retry, or give up the credit?**

Whether a rejected retry can be repaired depends on what went wrong. A changed field, message or beta can be put back as it was in the refused Claude request, and a model that isn't a permitted fallback can be swapped for one that is; in both cases, sending no token is the alternative. Elapsed time can't be repaired. Once over 5 minutes have gone by, the fallback credit token (beta `fallback-credit-2026-07-01`) returns `fallback_credit_token: has expired; retry without it`, and only a retry without the token remains.